**`claude_code.safety_event` on v2.1.307 through v2.1.311**

`claude_code.safety_event` is an OpenTelemetry event that Claude Code has stopped sending, but the cutoff on v2.1.307 through v2.1.311 depends on feature flags. On those versions, a session stops sending the event at its next feature-flag refresh. A session that doesn't fetch feature flags can keep sending it. Examples are sessions on Amazon Bedrock, Google Cloud's Agent Platform, or Microsoft Foundry. From v2.1.312, the event isn't sent at all.